An overspend alert at a dental equipment maker fires on the first run. The sales team's monthly Claude limit is stored as 300, meaning dollars, and the developer compared it directly with the amount from the cost report.

The units don't match. In a Usage and Cost Analytics API report with chat and session tags, which totals tagged projects, chats and sessions, amounts are in cents. The Python SDK exposes the figure as `row.cost.amount` on each row from `client.beta.organization.analytics.cost.list`:

```python
for row in rows:
    tags = row.group.tags or {}
    cost_code = tags.get("claude_apps", {}).get("cost_code")
    print(f"{cost_code}: {row.cost.amount} cents")
```

An amount of 25000 is therefore $250 USD, which is under the team's limit. The fix is to store the limit in cents (30000) or to divide the amount by 100 before comparing. These reports are in beta for eligible Claude Enterprise organizations.